**Q: Is being on Team or Enterprise enough to use Claude Code self-hosted environments, or can some organization settings block them?**

The plan alone isn't enough. Claude Code self-hosted environments, which execute cloud sessions on infrastructure your organization operates, are unavailable for organizations with Zero Data Retention enabled. They are also unavailable for organizations with the HIPAA configuration applied. Either one rules the feature out, even on an eligible plan.

For Team and Enterprise organizations with neither in place, the feature is in public beta and off by default. An Owner turns on **Allow self-hosted environments** on the **Cloud environments** admin page, which requires cloud sessions to be enabled for the organization.